Before a software company's IP counsel signs off on a demand letter, she wants a one-glance picture of the company she is about to confront. In send mode, the cease-desist skill of the ip-legal plugin in Anthropic's claude-for-legal repository has Claude present that picture as one short in-chat memo, before the draft, for her sign-off.

The memo, headed `## Counterparty diligence — [Entity Name]`, covers seven items: legal entity, size and resources, IP portfolio, litigation history, counsel, DJ-plaintiff risk (the chance the recipient files for a declaratory judgment) and relationship risk. It then lists the automatic escalations that the findings trigger under the practice profile's `## Enforcement posture`. It ends under **Confirm before I draft:** with two questions: whether to proceed against this counterparty, and whether any automatic escalation applies. The skill requires the memo because a letter's exposure depends on who receives it.